A one-line Python body such as `return open(path).read()` looks tidy, but in a script bundled with an Agent Skill on Claude Platform it is an example of what to avoid. It just fails and lets Claude figure out the problem. A better script catches conditions such as `FileNotFoundError` and `PermissionError` and deals with them explicitly in its own code. The guidance that error conditions belong to the script, not to Claude, goes by the name "solve, don't defer".